**I saw that SEP-3415 is marked Final. So MCP Events is out of beta now, right?**

No, those are two separate statuses. SEP-3415, the proposal for the Model Context Protocol's Events extension, is Final, but the extension itself (`io.modelcontextprotocol/events`) is still in Beta. It is an official extension that lets clients subscribe to upstream events so that an agent can react to them, and the Tasks and Events Working Group is the group that maintains it. For the full specification and documentation, go to the `modelcontextprotocol/ext-events` repository on GitHub, at https://github.com/modelcontextprotocol/ext-events.